**Calling Claude on Foundry without an API key**

Marcus leads a team building an internal scheduling assistant in Python on the company's Foundry resource. He is tired of handing a secret string to each new teammate, and he would like the service to sign in through the Microsoft identity system the company already uses.

For enhanced security, the `AnthropicFoundry` client in the Anthropic Python SDK can authenticate with Azure AD (Microsoft Entra) instead of an API key. Marcus builds a token provider with `azure.identity` and passes it as `azure_ad_token_provider`, alongside `resource`, which names the Foundry resource:

```python
from anthropic import AnthropicFoundry
from azure.identity import DefaultAzureCredential
from azure.identity import get_bearer_token_provider

token_provider = get_bearer_token_provider(
    DefaultAzureCredential(),
    "https://ai.azure.com/.default"
)

client = AnthropicFoundry(
    azure_ad_token_provider=token_provider,
    resource="my-resource",
)
```

No `api_key` appears in this constructor. Requests then go through `client.messages.create`, the same method used with a key.